A contractor is asked to keep a car-rental agency's year-old desktop bot running for now, without a rewrite. The config file was lost, so she must rebuild the tool definition to match executor code that reads `input.action`.

That field identifies the earlier computer use tool on the Claude API, `computer_20251124`, which puts each action in `input.action`. It needs the beta `computer-use-2025-11-24` and is declared as a `name: "computer"` entry with display dimensions (example values shown):

```json
{
  "type": "computer_20251124",
  "name": "computer",
  "display_width_px": 1280,
  "display_height_px": 800
}
```

The tool keeps working only on the models and platforms that offer it. Claude Opus 5 accepts it, while Claude Opus 5.6 and Claude Sonnet 5.6 return a 400 and need the computer toolset, `computer_toolset_20260801`. The two forms can't share a request.